**The `data` and `mediaType` fields a TypeScript `screenshot` returns**

`data` and `mediaType` make up the `BetaScreenshotResult` that the `screenshot` method of a beta computer toolset driver returns in Anthropic's TypeScript SDK, for instance a base64 PNG with `"image/png"`. The coordinates in Claude's calls are pixel positions in that image. Its companion method, `cursor_position`, answers with a `BetaComputerCursorPositionResult` of `{ x, y }`. `pngBase64()` belongs to your own desktop wrapper.

```typescript
protected override async screenshot(
  ctx: BetaToolsetCallContext,
  input: BetaComputerScreenshotInput
): Promise<BetaScreenshotResult> {
  return { data: await this.display.pngBase64(), mediaType: "image/png" };
}
```